An admin who wants to give Claude Tag a bundle in one multi-person Slack direct message, or to silence Claude in only that conversation, won't find a setting for it. Claude draws its bundles, instructions, and repositories for these conversations from two places, the workspace's page and the **Slack** page, so any change there reaches all of them in the workspace. The reason is that a group DM has no scope of its own.